**Q: We want users to see live transcript output inside the Zoom client, but RTMS runs on our server. How do people usually wire that up?**

The `zoom-rtms` skill in the partner-built Zoom plugin for Claude describes a common, optional architecture for this. You add a Zoom App SDK frontend that provides the in-client UI and controls, and your backend streams its Zoom Realtime Media Streams (RTMS) outputs to that frontend. WebSocket is the transport the skill names first, with SSE, gRPC, and queue workers among the alternatives. The split of duties is that RTMS covers the media/data plane, while frontend frameworks or Zoom Apps take care of presentation and user interactions.